Structural fields such as `token_endpoint` and `client_id` are locked once a Claude Managed Agents vault credential (beta) exists, so changing them means creating a new credential. If the new one targets the same `mcp_server_url` or `secret_name`, that key can be released from the old credential for reuse. The step that frees it also purges the old secret payload while leaving the key visible on the old record. Send `POST /v1/vaults/{id}/credentials/{cred_id}/archive` to do this, and then add the replacement.